**Order of operations: turn on the Compliance API before setting up Claude Tag channels**

A Claude Enterprise organization preparing to automate Claude Tag has one sequencing choice that affects how readable its history will be. The Claude Tag API is in beta, only Claude Enterprise organizations can use it, and its beta header value is `experimental-claude-tag-2026-10-21`.

1. **Turn on the Compliance API.** The Activity Feed records Claude Tag changes only while it is on. Changes from before it was first turned on, or from a period when it is off, leave no record.
2. **Set up Slack channels and workspaces.** Each setup records `ccr_agent_created` and `ccr_agent_slack_binding_created`. Both appear even when the request returns a channel setup error, since the channel was set up first.
3. **Add credentials to Claude Tag Bundles.** Each addition records a `ccr_agent_proxy_rule_created` event with the credential's `id` in `injected_credential_id`.

The order matters because two lookups rely on these early events.

*Channels.* Later `ccr_agent_updated` and `ccr_agent_deleted` events identify the channel in `agent_id`, using a `cagt_` ID that appears in no Claude Tag API response. The binding event pairs that ID with `slack_team_id` and `slack_channel_id`, the second being empty for a workspace. The match to Slack depends on the feed having recorded that event.

*Credentials.* A rule event without a credential ID is matched through the `ccr_agent_proxy_rule_created` event that shares its `rule_id`, again only if the feed recorded it. When a later `ccr_agent_proxy_credential_rotated` event lists the ID you found in `previous_credential_id`, take the new `id` from its `credential_id`.

With recording on, a single feed query covers edits made in claude.ai and edits made with the API. The two record the same events, with a few exceptions such as replacing a secret.